A travel agency's chat assistant lets customers retract a question and type a new one. The developer found that the abandoned question stayed in progress until Claude replied, and that the unwanted reply ended up in the conversation history.

The Anthropic Java SDK changed this in version 3.19.0 (2026-12-09) for its asynchronous beta message threads, `BetaMessageThreadAsync` and `StructuredBetaMessageThreadAsync`. Canceling the future that `send` returns now ends the turn. Closing the stream of `sendStreaming` before its response arrives ends it as well.

Once the turn ends this way, the messages it added are dropped from the thread's `messages()`, and the next turn can be sent right away. The exception is a reply that arrives at the same moment. The behavior needs Java 9 or later, so the developer should check both the SDK version and the runtime.